A local newspaper restored the database behind its sports-scores agent on Kubernetes. The servers are ready, but Helm reports the upgrade as failed.

An environment key may need replacing. After self-hosted Claude Managed Agents servers start, a Job checks each environment's key against the database. A key created after the backup isn't in the restored database, so the Job fails.

To check, set `$server` to the server's Deployment name in a second terminal:

```bash
server=$(kubectl -n cma-server get deployment -l anthropic.com/role=server -o jsonpath='{.items[*].metadata.name}')
```

Rerun the server's `helm upgrade` in the first terminal. While it waits, read the Job's log in the second, using a name from `environments` in the server values file:

```bash
kubectl -n cma-server logs job/$server-environment-<environment-name>
```

The line `Secret {namespace}/{name} records key {key}` confirms the cause. Any other error needs its own fix.